**Q: I updated my HTTP MCP server for the 2026-07-28 protocol behavior, but the MCP Inspector doesn't seem to exercise any of it. Doesn't it use the newest behavior automatically?**

It doesn't. For an HTTP server, the MCP Inspector has a protocol era setting, and its default is `legacy`. To exercise the 2026-07-28 behavior, set the era to `modern` or `auto`. You can do that in Server Settings, or as `protocolEra` in the catalog file, where the catalog is the Inspector's writable server list.

For an ad-hoc target, pass the era at launch with `--protocol-era`, which takes `legacy`, `auto` or `modern`:

```bash
mcp-inspector --server-url https://api.example.com/mcp --transport http \
  --protocol-era modern
```